`download` followed by `save_to` is the Anthropic Rust SDK's way to store a file that Claude created. `client.files().download(file_id)` retrieves it from the Files API, and `save_to(path)` writes it out. Each step is awaited and can fail, so each takes `.await?`.

```rust
client.files().download(file_id).await?.save_to(path).await?;
```

Whatever already exists at `path` is overwritten. For that reason the calling code should decide the destination and not take it from the file's own name.